When power users need even more usage than their seat provides, the extra can be bought, and the team's admins are the ones who can make the purchase. Anthropic calls this additional capacity, and it is bought for the team. The option belongs to the Claude Team plan and appeared in Anthropic's January 28, 2026 announcement of updates to that plan.